Between approving every tool call and approving none, Claude Managed Agents offers a per-call decision made by the server. Looking at which tool is called, with what input, and what the session contains up to then, the server picks one of three results: run, deny, or pause and ask you. You opt in with `"permission_policy": { "type": "auto" }`. No toolset kind, agent or MCP, starts with this `auto` policy, although it is the recommended choice for the built-in agent toolset.